An equity research associate covers retailers one week and chipmakers the next, and a rigid report layout keeps forcing awkward sections onto analyses that don't suit it. When adaptation is useful, the skill-creator skill's output-patterns.md reference, in the financial-analysis plugin of anthropics/financial-services, recommends a looser template that serves as flexible guidance. Its sample reads:

```markdown
Here is a sensible default format, but use your best judgment:

# [Analysis Title]

## Executive summary
[Overview]

## Key findings
[Adapt sections based on what you discover]

## Recommendations
[Tailor to the specific context]

Adjust sections as needed for the specific analysis type.
```

The opening line presents the layout as a default, the placeholders invite changes based on findings and context, and the closing line allows sections to shift with the type of analysis. That wording fits his varied coverage.